Inputs can vary in length from one Claude API request to the next, for example when an application passes along documents of different sizes. Starting September 29, 2025, the developer of such an application could request the maximum possible tokens without working out how large each input was. The addition that allowed this was a new stop reason, which Anthropic named `model_context_window_exceeded`.